The `cold-start-interview` skill of Anthropic's `ai-governance-legal` plugin includes a migration step for older setups. It applies when a populated `CLAUDE.md`, one with no `[PLACEHOLDER]` markers, exists at the old cache path but not at the config path. The skill then copies the file to the config path and tells the user what was migrated. The old cache path is listed first and the config path second:

```
~/.claude/plugins/cache/claude-for-legal/ai-governance-legal/*/CLAUDE.md
~/.claude/plugins/config/claude-for-legal/ai-governance-legal/CLAUDE.md
```